Ten minutes before a renewal call, an account manager at a software reseller wants to pull up what Zoho CRM holds about the customer. A colleague in finance has a different need: a more specific query across the same data. Both ask which tools would be available if Zoho CRM were connected to Claude.

Four tools in the Zoho CRM MCP server, listed in the Claude marketplace, deal with finding and reading records. Search_Records is the search tool. Get_Records and Get_Record retrieve records, one named in the plural and the other in the singular. The fourth, executeCOQLQuery, runs a COQL query, and it is the only tool on the list whose name is written without underscores.

The server is added from claude.com/marketplace/plugins/zoho-crm with the Add to Claude button.